Once a large model has worked out an apartment's renovation estimate, a home-repair app hands the small talk to Claude Haiku 5.5 or Claude Sonnet 5.5. The follow-up replies show no trace of how the estimate was reasoned.

Preserved thinking explains it. A model can use only some models' thinking blocks, and these two read few. Among Claude Opus 5 and the Fable, Mythos, 5.5, and 5.6 models, Claude Sonnet 5.5 reads just its own blocks and Haiku 5.5's. Claude Haiku 5.5 reads only its own. Both, like every Claude model, also read blocks from Claude Opus 4.8, Sonnet 5, Haiku 4.5, and earlier Opus, Sonnet, and Haiku models.

Blocks from, say, Claude Opus 5.5 are dropped for that request, with no error and no billing. The app should still send them: when the conversation returns to Opus 5.5, it reads them again.